Often 80% of the terms in a Fortune 500 procurement template are non-negotiable, which makes it a different thing to contest than the first draft of an agreement from a startup. That estimate belongs to the gotchas file for the contract-review skill in Anthropic's Small Business plugin. Because unrealistic advice spends the user's political capital for nothing, the skill has Claude fit each recommendation to the power dynamic and the context of the negotiation.